A lawyer reviewing a draft has to know which citations came from a research tool and which still need checking, and tagging each citation by source answers that. Accidental waiver of privilege is countered by applying privilege markers conservatively. Filing, sending and executing are consequential actions, so they wait for explicit confirmation. The README of Anthropic's `litigation-legal` plugin, the Litigation Counsel Plugin in anthropics/claude-for-legal, claims all three of these practices for the plugin.